**`inferenceStreamIdleTimeoutSec`**

`inferenceStreamIdleTimeoutSec` is the managed configuration key for the stream idle timeout in Claude Desktop. It takes an integer and was added in v1.44121.1, dated 2026-09-02. The long flat name is the MDM key for plist or registry deployment. JSON configuration, from a local file or bootstrap remote configuration, splits it into an `inference` object and a `streamIdleTimeoutSec` field:

```json
{
  "inference": {
    "streamIdleTimeoutSec": "<integer>"
  }
}
```